**`IBOCreator`: the Creator role for Zoom breakout rooms**

`IBOCreator` is the interface for the Creator role, one of the five roles that control breakout rooms in the Zoom Windows Meeting SDK. A user with this role can create and modify breakout rooms, configure their settings and preassign users. The partner-built Zoom plugin's guide in Anthropic's knowledge-work-plugins repository shows Creator as part of the host's typical role combination, alongside Admin and Data.